Owen has a leadership meeting in an hour and needs numbers on how his kitchenware brand's support is doing: how many conversations came in, how quickly customers got a first reply, how long issues took to close, and how happy people were. His boss will also ask whether the automated agent is doing better or worse than the staff.

Since the brand uses Richpanel, Owen can turn to the Richpanel AI connector for Claude from the Claude marketplace. According to Richpanel, the connector pulls reports "in one ask." The reports cover volume, first response, resolution time and CSAT, the customer satisfaction score. The connector can also compare Richpanel's AI against the human support team. Owen asks Claude for those four metrics in a single request and adds the AI-versus-team comparison for his boss's question.